**`sshClientPath` (beta) and `%LOCALAPPDATA%\` on Windows**

`sshClientPath`, a beta setting for third-party (3P) deployments of Claude Desktop, began accepting a Windows path that starts with `%LOCALAPPDATA%\` in v4.4212.0 (2026-10-29). Three conditions must hold: machine-wide policy (HKLM) sets the value, it is used with `sshTransport: system-openssh`, and Claude does not run as administrator. The release carried a warning that whoever replaces a program in that location can see SSH passwords and get around `sshHostAllowlist`.